Whole appliance manuals go into the prompts of a repair-guide chatbot, and its team wants that content in its Claude traces. The monitoring service, however, accepts trace records only up to a certain size.

Claude Platform's OpenTelemetry export has a setting for this on each destination, the configuration that tells the Claude API where to send spans. **Maximum content size in MB** is the most content that the API sends in each span. The field is optional and sits under **Advanced** in the **Traces** section. It shows up when **Span content** is set to **Full content**, so a team that can't find it should check that setting.

The Claude Console fills in a value based on the selected **Provider**. An admin changes it to fit what the observability platform accepts. Leaving the field empty makes the API send as much as it allows.